`cache_control` on a content block produces exactly one cache entry in Claude prompt caching. The entry is a hash of the prefix that ends at the marked block, and the hash is cumulative: it covers the marked block together with everything ahead of it in the Messages API request. Earlier positions get no entries of their own. A change to the marked block, or to any block before it, therefore gives a different hash on the following request.